Leila, a freelance mobile developer, keeps a text file of instructions that she pastes into Claude Code whenever she wants the same kind of side task done. She would prefer a dedicated helper built for that recurring job, but she doesn't want to author one from scratch by herself.

What fits is a custom subagent. Subagents are isolated assistants in Claude Code that take delegated tasks, work in their own context windows, and return focused summaries. A custom subagent can be created by asking Claude to write it. Leila might say, "Write me a subagent that generates documentation for my app's code." Claude does the writing, and she can then delegate that workflow to the subagent. Documentation generation and code review are both examples of workflows for which custom subagents are made this way.